A QA tester named Yusuf has the local test interface running, but he needs it to talk to the server his team is developing on port 3001. He checks builds on both a Linux box and a Windows laptop.

That interface is basic-host, the test host for MCP Apps (interactive UIs served by Model Context Protocol servers) in the `ext-apps` repository. It connects to a specific server through the `SERVERS` environment variable, passed inline as a JSON array of URLs. From `ext-apps/examples/basic-host/` on macOS or Linux:

```bash
SERVERS='["http://localhost:3001/mcp"]' npm start
```

On Windows, in PowerShell:

```powershell
$env:SERVERS='["http://localhost:3001/mcp"]'; npm start
```

Both forms keep the square brackets even for one server, and the URL includes the `/mcp` path. Yusuf then navigates to `http://localhost:8080` to select a tool and call it.